Settings > Privacy in Claude is where users on Free, Pro, Max, or Ultra plans can review a log of their shared chats. On that page, find the **Privacy settings** section and click "Manage" next to **Shared chats**. This opens a modal listing the chats the user has previously shared. The page's address is https://claude.ai/settings/data-privacy-controls.